**"Always encode" in SEP-2243**

"Always encode" is the name of a rejected option in SEP-2243, the Model Context Protocol (MCP) proposal created 2026-02-04 that exposes request fields in HTTP headers on the Streamable HTTP transport. It would Base64-encode every `Mcp-Param-{Name}` value unconditionally, whatever the tool parameter contained. Its advantage was having the simplest rules, with no conditional logic and no ambiguity. Its drawback was decisive: plain ASCII values become unreadable, and intermediaries must decode Base64 to inspect any value, which significantly undermines the motivation of the SEP. The chosen design encodes only unsafe values, as `=?base64?{value}?=`.